`fromEnv()` and `builder()` are the two starting points on `AnthropicOkHttpClient`, and together they give the Anthropic Java SDK three configuration styles:

```java
// System properties or environment variables
AnthropicClient a = AnthropicOkHttpClient.fromEnv();

// Key set in code
AnthropicClient b = AnthropicOkHttpClient.builder()
    .apiKey("my-anthropic-api-key")
    .build();

// Both combined
AnthropicClient c = AnthropicOkHttpClient.builder()
    .fromEnv()
    .apiKey("my-anthropic-api-key")
    .build();
```

The three appear side by side only for comparison. A real application should pick one style and create a single client, because each client has its own connection pool and thread pools.